The Common Room watchlist skill's report template is headed "Watchlist — [window]", where the window is the period checked. It holds an "Act on these" table, a "Champion moves" table and an "Also changed" list with one line per account with a smaller change:

```
## Watchlist — [window]

### Act on these
| # | Account / Contact | What changed | When | Why it matters | Next step |
|---|---|---|---|---|---|

### Champion moves
| Contact | From | To | New title | Role started | Fit | Next step |
|---|---|---|---|---|---|---|

### Also changed
[One line per account with a smaller change]
```